**A restricted pool's `ccpool_` ID in reads and writes**

The `ccpool_` ID of a restricted pool isn't hidden by the Claude Tag API. A restricted pool is a self-hosted runner pool that only some members may use, and reading a Slack channel or workspace that's on one returns the ID like that of any other pool. Writing that same ID back to the level that stores it makes no change to the environment. The API is in beta and limited to Claude Enterprise organizations.